The maximum lifetime setting on a Workload Identity Federation issuer in Claude Platform caps how long an incoming identity provider JWT may be valid. Anthropic computes the lifetime as the `exp` claim minus the `iat` claim, and the result must not exceed the issuer's configured maximum. The default maximum is 1 hour, and it can be configured separately for each issuer in the Claude Console.